**My change to the Anthropic Terraform provider only moves an error from apply to plan, and `breaking-changes` went red. Am I right that a red run here doesn't by itself mean I broke something?**

Yes. According to REVIEW.md in anthropics/terraform-provider-anthropic, the `breaking-changes` CI job knows nothing of the two allowed cases (an error moved from apply to plan, and a break that comes with a state migration) and has no allowlist, so it is often red on them. The job never applies, so it cannot tell that the apply already failed on the base branch, and it reports a moved error as `rejected`. Reviewers read its findings instead of trusting the result. A green run carries a matching caveat: it does not mean the exception's conditions hold.